Managing an entire mobile delivery pipeline through conversation with an AI assistant requires the assistant to reach the platform where that pipeline runs. For Bitrise, a platform for mobile continuous integration and continuous delivery (CI/CD), the Claude marketplace lists a server that offers this. According to the listing, the access it gives AI assistants is both secure and full. Its name is the Bitrise MCP Server.